Fourteen tools, whose names cover agreements, templates, legal requests, search, and uploads, come with one contract plugin on the Claude marketplace. Four refer to legal requests (`legal_request_action`, `legal_request_comment`, `list_legal_requests`, `show_legal_request`), two to agreements (`create_agreement`, `download_agreement`), two to templates (`list_contract_templates`, `start_contract_template`), two to search (`search_documents_public`, `search_results_public`), and two to uploads (`list_uploaded_files`, `render_file_upload_widget`). The remaining two are `get_full_document_text` and `update_form_field`. Together these make up the toolset of the LinkSquares plugin for Claude.